**Q: What's an outbox, in agent terms?**

In Anthropic's "Building always-on agents" guide, the outbox is where an always-on agent's finished work waits to be delivered, so the user gets the outcome rather than a live stream of every step. It is a separate table of outgoing messages, analogous to the event inbox that holds incoming events.

A dispatcher, usually a background service, does the delivery and is analogous to the worker that reads the inbox. It reads the pending messages, decides what to deliver, and sends those to the user. When the agent defers a tool call to ask the user something, that request can go through the outbox or be shown directly in the interface.